# Worked example: adding a second cluster to a Claude Enterprise MCP tunnel

A team runs an MCP tunnel for Claude Enterprise on one cluster, deployed with the Helm chart's default values. It wants a second cluster to serve the same tunnel with its own install of the tunnel stack.

**Checking the tunnel's type.** The team opens the tunnel's page in claude.ai. A **Beta** badge, a **Beta token** label, or a missing **Connect tokens** section would mark a research preview tunnel, and the "Upgrading from research preview" guidance would have to be read first. This page shows **Connect tokens** and neither Beta label, so the team continues.

**Meeting the prerequisites.** The new cluster must satisfy the Helm prerequisites, which include its own IP allowlist entry and its outbound connections.

**Counting tunnel clients.** A tunnel can have three tunnel clients at most across all installs, with each pod or Docker Compose host counting as one. The Helm value `gateway.replicaCount` is 2 by default, so two clusters left at the default would total four. Two splits use the full allowance:

| Existing cluster | New cluster | Total | Change to apply in the existing cluster |
|---|---|---|---|
| 2 | 1 | 3 | None |
| 1 | 2 | 3 | Lower the count from 2 to 1 |

The team picks the second split, so it applies the new count in the existing cluster. If the tunnel also had an added Docker Compose host, that host's one client would leave room for only one pod in each cluster.

**Deploying.** From a new directory, the team follows the Helm setup from start to end with a count of 2. The setup instructions mark each step that differs for another install of an existing tunnel.